**Q: I'm replacing the policy on an AWS KMS key that already encrypts our Claude workspace data. How do I keep the existing data readable?**

Include a statement that lets Anthropic go on decrypting the data already protected by your customer-managed encryption key (CMEK):

```json
{
  "Sid": "AllowAnthropicCMEKDecryptExistingData",
  "Effect": "Allow",
  "Principal": {
    "AWS": "arn:aws:iam::915198916910:role/anthropic-cmek-client-us"
  },
  "Action": "kms:Decrypt",
  "Resource": "*",
  "Condition": {
    "StringEquals": {
      "kms:EncryptionContext:anthropic:compartment_uuid": ["<COMPARTMENT_UUID>"]
    }
  }
}
```

Fill the `kms:EncryptionContext:anthropic:compartment_uuid` list with the compartment ID of every workspace the key is attached to now or was attached to earlier. Listing only the current workspaces is incomplete, since past ones belong in the condition too.